**Q: I run a small advisory practice. My impression was that Schwab's collaboration with Anthropic is about moving firms like mine onto a brand-new set of tools. Is that the idea?**

A: No, Schwab describes the reverse. Its statement on Anthropic's Claude for Financial Advisors page says that the collaboration reflects Schwab's commitment to helping registered investment advisors (RIAs) "leverage innovation within the tools they already use." Schwab says that the goal is to make it easier for RIAs to serve clients, scale their practices and grow with confidence. It also argues that the future of advisor technology depends on how well firms can connect trusted data, powerful intelligence and everyday workflows.